**Four mistaken beliefs about self-hosted SDK workers**

These corrections apply to self-hosted environments in Claude Managed Agents (beta, header `managed-agents-2026-04-01`, on the Claude API and Claude Platform on AWS). Names are given in Python form.

**"A directory in `read_only_roots` cannot be modified."** This option belongs to `AgentToolContext`, the execution context for tool calls, and it makes the `write` and `edit` tools refuse paths under the listed directories. It is a guardrail for the file tools, not a sandbox. The `bash` tool is unaffected. TypeScript spells the option `readOnlyRoots`, and Go spells it `ReadOnlyRoots`.

**"I have to list memory store directories by hand."** `EnvironmentWorker`, the helper that handles polling, setup and tool runs, does it for you. It adds the directories of the session's memory stores to `allowed_roots`, the list of extra directories that the file tools can reach.

**"A read-only store needs extra setup to block the edit tool."** When a store is attached with `access: "read_only"`, `EnvironmentWorker` adds its directory to `read_only_roots`. As in the first item, this covers the file tools and leaves `bash` unconstrained.

**"The poller's defaults are fine for a loop that launches sandboxes."** `work.poller()` gives your loop each claimed session, and its `auto_stop` option defaults to `True`, which posts a stop signal as soon as the loop body finishes with a work item. A loop that starts a sandbox and moves on should set `auto_stop` to `False`. The duty then passes to the worker in the sandbox, which must post the stop when the session's work ends. `ant beta:worker run` and the `handle_item()` method of `EnvironmentWorker` both do so.